When an already approved drug is changed in dose, route, indication or formulation, precedent shows which departures from a reference product required new data and which bridging study designs earlier 505(b)(2) applications used. Claude gathers those two points from similar approvals in Drugs@FDA, along with the indication's approval history and any earlier 505(b)(2) approvals for that kind of modification. The instructions come from the 505(b)(2) research track of the clinical-trial-protocol skill, which is part of Anthropic's anthropics/healthcare GitHub repository.